**`getVODChannelDetail`, `UpdateVideoChannel` and `DeleteVODChannel` (Zoom Events API)**

`getVODChannelDetail`, `UpdateVideoChannel` and `DeleteVODChannel` act on a single Video On-Demand (VOD) channel in the Zoom Events API. The first gets the channel's details with GET, the second updates the channel with PATCH and the third deletes it with DELETE. All three need a hub ID and a channel ID. They are listed in the Events reference of the partner-built Zoom plugin for Claude.

```
GET    /zoom_events/hubs/{hubId}/vod_channels/{channelId}
PATCH  /zoom_events/hubs/{hubId}/vod_channels/{channelId}
DELETE /zoom_events/hubs/{hubId}/vod_channels/{channelId}
```